Self-written test questions are a way to check that Claude understands a knowledge base supplied in a prompt. The prompt asks Claude to make up questions and answer them from the entries, in the required response format. Anthropic's IT support example phrases the request like this:

```text
Write some test questions for yourself and answer them using the knowledge base, just to make sure you understand how to use the knowledge base properly.
```